**Avoiding a startup failure when turning off model reply records**

Turning off the records of model replies in self-hosted Claude Managed Agents can leave a server unable to start if that server still runs an earlier release. Bring all servers, without exception, to the latest release before touching the configuration. Only then add the setting, and finish by restarting the servers. The setting that requires this upgrade-first sequence is `store.model_request_retention_days`.